**Q: We deal with long contracts and planning threads that go on for ages. How much material could the Claude Team plan handle when it launched, and what did Anthropic say it was good for?**

The Claude Team plan launched on May 1, 2024 with a 200K context window, which is the amount of material the model can work with in a conversation. Anthropic named three uses. Businesses could process long documents, such as research papers and legal contracts. They could discuss complex topics, such as financial forecasting and product roadmapping. They could also maintain multi-step conversations, such as customer support inquiries and project planning discussions. According to Anthropic, this helps individuals and teams gain deeper insights from their data.